**Q: My identity provider needs a custom scope before it will emit groups. If I put it in `scopes` on the Claude apps gateway, it gets added to the defaults, right?**

It replaces them. `oidc.scopes` in `gateway.yaml` is a full override of the OpenID Connect scopes the Claude apps gateway requests, and the default is `[openid, profile, email, offline_access]`. Set it when your provider rejects scopes it doesn't recognize or requires a custom scope to emit groups or email, and repeat every default you want to keep:

```yaml
oidc:
  scopes: [openid, profile, email, offline_access, your-custom-scope]
```

The list must include `openid`. Dropping `offline_access` disables refresh tokens, which means developers have to run the browser login again every `session.ttl_hours`.